**Defense Access: Credential Management**

Credential Management under Defense Access, an access level of Anthropic's Cyber Verification Program (CVP), ends the use of static credentials by the Cutoff Date of December 15, 2026. Downloaded, exported, or otherwise long-lived static credentials, including API keys, must not be used to access the model. On each deployment platform the customer uses, all Approved Users (people approved for the access) and all workloads must authenticate with short-lived credentials issued and managed by that platform's native identity service.